**"No seat assigned" for swapping seat types on a Claude Team plan**

"No seat assigned" is a seat tier option on Claude Team plans that temporarily takes a user off a seat without removing them from the organization. It makes a swap possible without buying a seat. Suppose all five Premium seats are assigned, User A is on Premium, and User B is on Standard:

1. Set User A to "No seat assigned," which frees one Premium seat.
2. Set User B to "Premium."
3. Set User A to "Standard."

User A cannot use Claude while unassigned.